**Q: Surely policy-redraft just assumes the regulation I point it at is still in force?**

No. The policy-redraft skill in the regulatory-legal plugin (Anthropic's anthropics/claude-for-legal repository) tells Claude to verify that the rule is current before producing the redraft. It uses the same rule-status check as the plugin's policy-diff skill, looking for delays, stays, injunctions, rescission proposals, vacatur or amendments when a red flag appears. If Claude cannot verify the rule's status, the skill has it emit a banner that begins `⚠️ RULE STATUS UNVERIFIED`. The banner warns you not to apply the redraft until you confirm the rule's status at the Federal Register docket or with outside counsel.